A performance score can show that an AI agent is doing badly without showing how to fix it, which once left an engineer rewriting the agent's prompt by hand and guessing. Closing that loop was, according to League CEO Dan Galperin, the toughest task his engineers gave Claude. The resulting system reads League's internal scores for the agents in its member experiences and rewrites the prompts of low scorers on its own, so failing agents now receive new prompts automatically.